**Q: `cost-optimize` is just an older name for `hillclimb`, isn't it?**

No, they are two separate commands of the Claude API skill, and they played different parts in Anthropic's tau2-bench retail work. The public harness, as shipped, sent the whole conversation uncached on every turn. An earlier run of `cost-optimize` produced the prompt caching configuration for it: one cache breakpoint on the system prompt and one on the latest message. The `hillclimb` command drove the two searches over effort, model, and prompt edits, which started from Claude Opus 5 and Claude Sonnet 5. Both searches ran with that caching turned on, so their savings were measured from a baseline that was already cached.